A notice appears every time Claude writes something about a sensitive subject, like health or politics, to its memory. Earlier conversations are not mined for such details, because saving covers only what comes up after the user opts in and never applies retroactively. Both behaviors, described by Anthropic on August 25, 2026, belong to the memory setting named "include sensitive topics in memory" and apply while it is switched on.